**A role-level off setting and the Claude Enterprise default**

A custom role's off setting held when Anthropic changed a default for eligible existing Claude Enterprise organizations. The default in question switched on the experience that joins chat with Claude Cowork, known as unified Claude. At the time of that change, any custom role with unified Claude turned off was left without it, according to Anthropic's Claude changelog.